A newsletter tool has Claude send campaigns only to mailing lists that an editor has cleared, and the send function enforces this in code. The app uses async tools on the Claude Messages API, which answer slow calls with `status: "running"` and deliver results later. The developer asks whether injected text is now harmless.

It is contained but not harmless. Tool output can't get past the checks in the application's code, so an uncleared list stays blocked. Output can still change which approved step or listed value Claude uses, and when. A planted sentence might steer it toward the wrong cleared list or an early send. Three practices lower this risk without removing it: treating all tool output as untrusted, having code say where third-party text came from, and escaping angle brackets in that text as `&lt;` and `&gt;`.